The missing signature error from the Claude API looks like this:

```text
messages.{i}.content.{j}.thinking.signature: Field required
```

It means that a thinking block, the content block holding Claude's reasoning, was rebuilt without its `signature` field. To fix the request, send back the block that came in the response. A thinking block can't be written by hand, so the original is what the request needs.